**What does the Go refusal middleware remove from my history?**

*A stored assistant turn has thinking and tool calls ahead of a `fallback` block. Does the Claude Go SDK send those back?*

Most of them are removed. In the C#, Go, and Java SDKs, the client-side refusal fallback middleware (beta) cleans any history turn containing a `fallback` block, the marker for a handover between models. Besides dropping the `fallback` blocks themselves, it removes these from before the last `fallback` block in that turn:

- thinking blocks
- `connector_text`
- every `tool_use`
- each `server_tool_use` that has no result

The cleanup happens before the request is sent. In Go the middleware is `betafallback.BetaRefusalFallbackMiddleware()`, in C# `BetaRefusalFallbackHandler`, and in Java `BetaRefusalFallbackInterceptor`. The Python, TypeScript, Ruby, and PHP middleware does less of this cleanup.